An insurance-quote service routes its Claude API traffic through an in-house gateway that picks the key out of each request. The team upgrades the Anthropic SDK, and every call begins failing with 401, although the key is unchanged and valid.

The header carrying the key has moved. Anthropic SDK and `ant` CLI releases that send API version `2026-10-21` by default send the API key like this:

```
Authorization: Bearer <key>
```

A proxy or gateway that reads only `X-Api-Key` finds nothing there, and the result is a 401 `authentication_error`. Microsoft Foundry clients are the exception: they don't send the key as `Authorization: Bearer`.

The fix belongs in the gateway, which should be changed to read the `Authorization` header. Rotating the key would not help, because the gateway would still be looking in the wrong header.